**Which parts of the Claude Code screen can be customized?**

In a fullscreen Claude Code terminal session, messages, tool call rows, and the spinner can be redrawn, while the prompt belongs to Claude Code itself. New elements can appear around the prompt and transcript: a status line below the prompt, a band over it, a log line inside the transcript, a toast in the transcript's top right corner, and a pane forming a right-hand sidebar (a narrower terminal puts it above the prompt). The feature that does all of this is the mod, a Claude Code plugin that contains hook code.